**"We were only one version behind"**

A freight broker's agent clicks through carrier websites to collect rates. It runs on Amazon Bedrock with Claude Haiku 5.5 and the `computer_20251124` tool, the computer use tool version it has always sent. The team assumed that so recent a setup would carry over to Claude Sonnet 5.6, yet the first trial returned a 400 error.

On Amazon Bedrock, Claude Haiku 5.5 and Claude Sonnet 5.5 accept `computer_20251124`. Claude Sonnet 5.6 doesn't: it supports computer use through the `computer_toolset_20260801` toolset and returns a 400 error for all earlier tool versions.

The Bedrock code has to replace the tool with the toolset and drop the old tool's beta header. The request and agent loop also need an update, since Claude can send several actions in one turn with the toolset.